The operations lead of a city bike-share program wants a weekly view of rides by station, with a headline number at the top. She is comfortable asking questions in plain English but has never built a report herself.

Her program's data lives in Qlik Cloud, so the Qlik listing in the Claude Marketplace covers both halves of the job. It lets users query and filter data with natural language, so she can ask Claude about rides and narrow the results to the stations she cares about in ordinary sentences. It also lets users build dashboards by creating sheets, charts and KPIs (key performance indicators). She can ask for a sheet, a chart of rides per station, and a KPI for total rides. She begins at claude.com/marketplace/plugins/qlik with "Add to Claude," which connects Claude to her Qlik Cloud tenant.